Every press release at Helen's trade association passes through the same steps in the same order: drafting, editing, sign-off. She wants agents to help, but she needs the order to hold each time and wants to see afterward which step did what.

Anthropic's "Building Effective AI Agents" guide describes sequential workflows for such work. They use predetermined control flow with defined execution paths, so transitions from one agent to the next are predictable. The guide calls them ideal for repeatable processes, giving document approval chains and compliance checks as examples. It adds that they provide clear audit trails and deterministic behavior, which makes them well-suited to regulatory environments where process consistency and traceability are critical. Helen's process is a document approval chain, so she would define the path in advance and move each release along it.